**Resetting every new conversation to the default model**

Claude Desktop on 3P (third-party) can either carry a user's last model choice forward or begin fresh each time. An administrator who wants every new conversation and task to open on the default model, at the default effort, turns on the boolean key `alwaysStartWithDefaultModel` ("Always start with the default model") in the managed configuration. It has been supported since version 2.110.0. This is not a lock: once the conversation or task has started, people remain free to pick a different model and a different effort level.